**First time doing a restore of self-hosted Claude Managed Agents on Kubernetes. The old server is running again, but my client has nothing to talk to. Which port, and how?**

Forward port 8400 to your machine. Store the name of the server's Deployment in `$server`, then start the forward:

```bash
server=$(kubectl -n cma-server get deployment -l anthropic.com/role=server -o jsonpath='{.items[*].metadata.name}')
kubectl -n cma-server port-forward --address 127.0.0.1 svc/$server 8400:8400
```

Leave the port-forward command running. Open a second terminal, point your client at the server there, and do the rest of the work in that terminal. That includes correcting the restored records, such as repeating changes made since the backup and revoking environment keys again.